**Q: Claude profile: what's it for?**

A Claude profile gives you two things. You pick a username, a unique @name, and you get a profile page of your own where you can share your artifacts. Anthropic's changelog files the feature under Artifacts, and its illustration shows a profile page with a name, an @username, a photo and a trip planner. Profiles and usernames are in beta on the Max and Ultra plans, with Max included as of Anthropic's December 15, 2026 announcement.